The style rules of `tres-report-analyzer`, a skill in the TRES Finance plugin for Claude Code, set three conventions for numbers and punctuation in a summary of a TRES Finance report. Claude is told to use actual numbers from the data and avoid vague descriptions. Large numbers are to be rounded sensibly, with the skill's example being `$1,234,567.89 -> $1.23M`. Em-dashes and en-dashes are not allowed, and `--` is written in their place.